Three results are worth testing in a client that asks the Claude API for higher output speed. One is success, marked by `"fast"` in `usage.speed`, which a supported model produces. Another is a `429` or `529` error, meaning rate limits, ramp limits, or capacity were exceeded. The last is an error from a model that lacks support, although Claude Opus 4.6 sent with the `fast-mode-2026-02-01` beta header is an exception to that rule. All three trace back to the fast mode parameter, `speed: "fast"`.